A sailing school's booking assistant has a tiny curl health check. The developer wants it to run on her personal sign-in, so she pastes her login token where the API key used to be and leaves the rest of the line alone:

```sh
-H "x-api-key: $SECRET"
```

That puts the token in the wrong place. The Claude API takes the two kinds of credential in different headers: an API key goes in `x-api-key:`, and an OAuth token, the kind issued by a login with Anthropic's `ant` command-line tool, goes in `Authorization: Bearer`. Converting a raw curl or Python httpx script means replacing the header itself:

```sh
-H "Authorization: Bearer $(ant auth print-credentials --access-token)"
```

If the converted call answers 401, adding `anthropic-beta: oauth-2025-04-20` is the next thing to try.